**`aws_iam_role` and `aws_iam_role_policy` in the removal plan**

`aws_iam_role` and `aws_iam_role_policy` are the only resource types that should appear in the Terraform plan when you remove Anthropic's access to a customer-owned Amazon S3 bucket for Enterprise Frontier Safeguards (EFS, in beta). Confirm that before typing `yes`. The plan comes from the removal command in the Terraform file's header, run in that file's folder with the region and values from setup. Warnings about `-target` are expected. Your data is kept, and a later apply recreates the roles.